**`ThreadPoolExecutor` for a full benchmark run**

`concurrent.futures.ThreadPoolExecutor` is the way to scale the Claude Cookbook agentic search harness from its demo to a full benchmark: wrap `sample()`, the per-question agent loop, in the executor. The Anthropic Python client is thread-safe, and the SDK's built-in retry already covers 429 and 529 errors. At concurrency 50, DeepSearchQA-900 finishes in roughly 2 hours. Server-tool throttling is an exception, since it arrives inside a 200 response where client retries don't help. The harness raises the retry count from the default of 2:

```python
client = anthropic.Anthropic(
    max_retries=20,
    timeout=anthropic.Timeout(5.0, read=3600.0, write=600.0, pool=600.0),
)
```